The working folder is the folder on the user's machine that Claude Cowork reads from and writes to. For a PRD (product requirements document), the user drags the relevant files into one folder and points Cowork at it. Those files are the organization's PRD template, a recent PRD whose depth the user likes and, optionally, research notes on the problem. An example folder, Product / prds, holds prd-template.docx, PRD-bulk-export.docx and saved-views-research-notes.md. Cowork writes the new PRD back to that folder.